The plugin-dev hook-development skill gives a five-step procedure for testing changes to Claude Code hooks, the automations triggered by Claude Code events:

1. Edit the hook configuration or scripts.
2. Exit the Claude Code session.
3. Restart with `claude` or `cc`.
4. The new hook configuration loads.
5. Test the hooks with `claude --debug`.

The exit and restart steps are there because hooks load only when a session starts.